**How to manage MCP connections from your own host**

These steps apply to the Claude Agent SDK for TypeScript when the host application, not the engine, handles Model Context Protocol (MCP) connections for a plugin.

1. **Load the plugin without its MCP discovery.** Add this property to the plugin's entry in the `plugins` option:

   ```ts
   skipMcpDiscovery: true
   ```

   Version 0.3.172 introduced the setting, which applies per plugin. Skills and hooks still load from the plugin path, but the engine does not re-read the plugin's `.mcp.json`.

2. **Give each server its own request timeout.** The `mcp_set_servers` control request gained a `request_timeout_ms` option in 0.3.198. It is set per server, so a slow server and a fast one can have different values.

3. **Show readable tool names.** Read the `tool_use_meta` sidecar on assistant messages. Added in 0.3.179, it supplies display-friendly names so that the interface can avoid raw wire names. Version 0.3.181 added `tool_use_meta.icon_url`, populated from MCP server directory metadata. The sidecar is optional, so handle messages that lack it.

4. **Decide what credentials sandboxed commands can reach.** If the session also runs sandboxed commands, use `sandbox.credentials` in settings. Its types arrived in 0.3.187 for denying credential files and environment variables. Version 0.3.199 added `mode:"mask"` and a per-credential `injectHosts`, for injecting masked credentials into sandboxed commands.

All four steps together need version 0.3.199 or later.